**Telling Zoom where a Team Chat bot lives**

Before a Zoom Team Chat bot can receive events, Zoom needs the address of the bot's server and the command that invokes it. The address is a public HTTPS URL ending in `/webhook`; while testing locally, it is the URL that ngrok gives the local server, such as `https://abc123.ngrok.io/webhook`. The command in the sample bot is `/mybot`. Both go into the app's Zoom Marketplace settings, as Bot Endpoint URL and Slash Command, under Features → Team Chat Subscription, and are stored with Save. These steps come from the team-chat skill's chatbot setup example in the partner-built Zoom plugin of Anthropic's knowledge-work-plugins repository.